**`client.Beta.Models` in the C# `Anthropic` package**

`client.Beta.Models` exposes the Models methods that accept beta headers in version 13.0.0 of the C# `Anthropic` package, the first to use Claude API version `2026-10-21`. Its methods take the `ModelListParams` and `ModelRetrieveParams` classes from `Anthropic.Models.Beta.Models`. The same-named classes in `Anthropic.Models.Models` have no `Betas` property anymore.

```csharp
using Anthropic.Models.Beta.Models;

var page = await client.Beta.Models.List(new ModelListParams { Betas = [beta] });
```